Claude Code, Anthropic's agentic coding tool, let Anthropic data scientists build entire React applications even though they were not fluent in TypeScript, according to the company's July 24, 2025 article. The applications visualized RL model performance and were produced through one-shot prompting in a sandbox environment. Given the simplicity of the task, the data scientists made slight tweaks and tried again whenever the first prompt was not sufficient.